A customer tells the founder of a restaurant rota tool, "this is great but I wish it could also..." and names payroll export. The founder has automated most of his feedback handling and wonders whether he can stop taking these calls.

Anthropic's Founder's Playbook says to keep a human in the user feedback collection loop, because a comment like this requires interpretation. Is the request a core need or a nice-to-have? Is it specific to this customer or representative of a segment? Is the missing feature the real problem, or is something upstream in the onboarding? The guide's position is that no tool can answer those questions. It gives logistics such as scheduling and bug triage to Claude Cowork, while the nuanced exploration of feedback needs a person, so he should keep someone on those calls.